**Weird one: a coworker connected a credential in claude.ai, our nightly job ran, and a plugin vanished from the Claude Tag Bundle. What happened?**

Most likely your job overwrote a change it never saw. For some services, claude.ai adds Anthropic's plugin for that service when a person connects a credential. Update Bundle Plugins in the Claude Tag API (beta, Claude Enterprise organizations only) removes every plugin missing from the list you send, so a saved copy without that plugin deletes it.

People can also edit the list by hand in claude.ai, and read-only mode doesn't stop them. Change the job to call Get Bundle Plugins first, merge in anything added since its last request, and then update. This matters because a removed plugin can't always be added back.